An MCP tunnel on Claude Platform (research preview) can get its CA, its server certificate and its tunnel token from a single command, which also registers the CA along the way. All of this happens after the tunnel has been created or attached to, and the results end up together in the directory or Kubernetes secret chosen with `--output`. The command is `setup init`, part of the `setup` binary in the `mcp-proxy` image.

```bash
setup init --api-url <claude-api-base-url> --output k8s-secret:NAME
```